**I'm new to this. When Cresta says to use your own product before selling it, how did they decide their agent builder was ready for outsiders?**

Using your own product internally is called dogfooding, and "Dogfood your products" is one of the best practices the Cresta team took from building Conductor, its agent builder on the Claude Agent SDK. Conductor ran as an internal tool first. The bar for turning it into a product was the quality of what it produced: Cresta made that move only once Conductor's output matched what an engineer with deep AI expertise would build.